A technician is still at a milling machine with a failed spindle, and the integrator writing records for it needs to know how to describe a stoppage that has not ended. The downtime record contract in Anthropic's claude-for-manufacturing plugin includes a sample YAML record for this case: a diagnosed spindle failure with the technician not yet finished. The lines that carry the pattern are these:

```yaml
ended_at: null
duration_minutes: null
source_system: breakdown_diagnosis
safety_flagged: false
safety_reason: "none of the safety triggers shown"
diagnosis_state: advisory
technician_step: pending
```

Null in `ended_at` means still down, and `duration_minutes` stays null rather than zero. `advisory` marks the cause as unconfirmed, and `pending` says the chain paused and is waiting for the technician. The safety flag is stated explicitly, with its reason.